**For my tests: does `session.agent` in the Managed Agents create response show the stored agent definition, or what the session will really run with?**

It shows what the session runs with. In Claude Managed Agents (beta), the response's `agent` object is a resolved snapshot taken after the session's overrides are applied, so your tests can check the overridden values directly. This Python example overrides the model and clears the system prompt:

```python
session = client.beta.sessions.create(
    agent={
        "type": "agent_with_overrides",
        "id": agent.id,
        "model": {"id": "claude-sonnet-5-6"},
        "system": None,
    },
    environment_id=environment.id,
)
print(session.agent.model.id)
print(session.agent.system)
```

The first line prints the overriding model, `claude-sonnet-5-6`, and the second reflects the cleared system prompt. The snapshot's `id` and `version` still name the base agent.